**What is "Sealed Safety Data"?** Saw the term while reading about customer-held buckets in Enterprise Frontier Safeguards. Can the customer open it?

They can't. In a customer's own Enterprise Frontier Safeguards (EFS) bucket, Sealed Safety Data is where your platform's prompts and instructions from that customer's traffic are stored, encrypted. The customer's team can't read it, even though it sits in their bucket. That doesn't make all of the text invisible, however. The bucket also has Transcripts, which are readable copies of prompts and responses, and Safety Cases. The customer's team can read both, and they show part of the same prompts and instructions. A platform that needs its prompts kept from the customer should hold the bucket itself.